**Nine of my Compliance API calls succeed and one returns a bare `Not found`. Same key, same header. What now?**

Compare that one path with the Compliance API reference. With a correct `x-api-key` header, a correct key and other paths working, the path is what needs checking.

You have to reason from the surrounding calls, because the response alone can't settle it. An unauthenticated request and a nonexistent path both get status 404, type `not_found_error` and message `Not found`. No resource ID plays a part, which is why a list call such as `GET /v1/compliance/activities` can return the same body. Flagged message reads, Security posture and the transparency log endpoints have additional causes of their own.